**I'm new to UGC ads and trying to see how far this plugin goes. What parts of the process do the skills in UGC Video Ads Skills - Automations.app touch?**

The listing for UGC Video Ads Skills - Automations.app in the Claude marketplace describes 17 skills for user-generated content (UGC) video ads. By that description, they cover creator briefs, hooks for the first three seconds, scripts, product demonstrations, testimonials, vertical 9:16 production, captions and editing. They also extend to creative variants, testing, measurement, localization and compliance. Keep in mind that the plugin is instruction-only, so its coverage of production and editing comes without any built-in recording, media generation or publishing.